**Q: I came across something called the Avanquest PDF API Extension while browsing Claude plugins. What is it, exactly?**

The Avanquest PDF API Extension is a plugin listed in the Claude marketplace, under claude.com/marketplace/plugins. Technically it is an MCP server, meaning a server that uses the Model Context Protocol to offer tools that Claude can call. Its job is to give Claude Desktop access to PDF tools, and those tools work through the Avanquest PDF API. The marketplace page has an "Add to Claude" link and names 22 tools, including `pdf_merge`, `pdf_compress`, `pdf_convert_to_word` and `pdf_ocr`. Its address is https://claude.com/marketplace/plugins/avanquest-pdf-api-extension.